Parcha is a company that helps banks and fintechs onboard customers efficiently while strengthening compliance. Financial institutions use its product to scale their customer due diligence processes with AI. Anthropic's customer case study on Parcha names four of its clients, described as among the world's largest fintech companies: Airwallex, Pipe, Flutterwave and Alloy. Parcha helps these companies navigate complex regulatory requirements while they maintain rapid growth.